David-Alexandre Jost, Chief Technology and Innovations Officer of the Epilepsy Foundation, told Anthropic in a customer Q&A that the Foundation chose early on to have authoritative content from the start. His reason was that scared people searching for a cure or a treatment end up on forums and sites no one has checked. On epilepsy.com, he said, nothing is published until the editorial board and the marketing team approve it. Jost credited that process as the reason Sage, the Foundation's Claude-powered assistant, could be grounded in this knowledge base, and he called the grounding the difference between Sage and prompting any AI chatbot.